Elena is in-house counsel at a logistics company, and almost none of her work involves lawsuits. She reviews supplier agreements and advises managers, and she wonders whether court rulings protecting AI-assisted trial preparation say anything about her use of Claude.

Those rulings concern work-product protection, which is generally tied to litigation and whose scope varies by jurisdiction. For legal work done with Claude that isn't litigation-related, Anthropic says the focus would be on two other things. One is attorney-client privilege, where it applies, which protects confidential lawyer-client communications on legal advice. The other is Anthropic's contractual no-training and confidentiality commitments under its commercial terms. Neither depends on litigation, so both are relevant to Elena's contract reviews. This is Anthropic's perspective as of June 2026, not legal advice, and whether a given configuration meets her obligations is a question for counsel.